Conflict management in the clinical-trial-protocol skill, from Anthropic's life-sciences repository, begins with the sponsor reviewing investigators' financial disclosures. If a potential conflict of interest (COI) is identified, the next step is to assess whether it could affect data integrity. The skill lists four mitigation strategies: increased monitoring, independent data verification, excluding the investigator from the study, and disclosing the COI to the institutional review board (IRB) and in publications. The IRB may review and approve, or it may require additional mitigation.